**Troubleshooting AI-Assisted Career Planning**

These entries apply the guidance in "AI in career planning," part of Claude Academy's AI Fluency for Students course, to problems a student may meet when using Claude or another AI.

**Problem: My AI-written resume and cover letter could belong to anyone.**
*Cause:* The AI produced generic content. Employers can immediately recognize generic AI-generated application materials, which makes them ineffective.
*Fix:* Use the AI for support while keeping your own voice. Every representation of yourself should remain authentic.

**Problem: I asked the AI which career to choose, and the answer does not feel like mine.**
*Cause:* The AI was treated as a machine that makes decisions. The lesson describes its proper role as a thinking partner.
*Fix:* Tell the AI that you want help thinking through your options, and keep the choice for yourself.

**Problem: I have many ideas from the AI but no direction.**
*Cause:* Research, brainstorming and practice are the activities at which the lesson says AI excels. Strategy is not on that list, because driving it is the student's job.
*Fix:* Decide what you are aiming for, then direct the AI's research and brainstorming toward that aim.

**Problem: I read long AI explanations of a skill and still cannot do it.**
*Cause:* Reading alone is passive consumption. Building a skill with AI requires specific goals and active practice.
*Fix:* Name the particular capability you want to develop, practice it yourself, and have the AI act as your coach while you do.